Modified model requests are a possible cause when calls to your inference provider fail on a newly upgraded self-hosted Claude Managed Agents server. If the previous release was 0.16.0 or earlier and a proxy sits on the outbound path, look at what the proxy puts into the requests that it passes along. One addition needs to be disabled in the proxy for the new release: `cache_control`.